Nadia runs internal tools for a logistics firm and wants Claude to answer staff questions from a long operations handbook. She has read about many elaborate techniques and wants the simplest design that works as a starting point.

That design is basic RAG (Retrieval Augmented Generation), a bare-bones approach that many in the industry call "Naive RAG". The Claude Cookbook's Contextual Retrieval guide (September 2024) describes it in three steps:

1. Chunk the documents by heading, so that each chunk contains only the content from one subheading.
2. Embed each document, turning its text into a vector.
3. Use cosine similarity to retrieve the documents needed to answer the query.

For Nadia, this means splitting the handbook at its subheadings, embedding the pieces, and fetching the closest ones for each question. The guide uses this pipeline to establish a performance baseline before introducing Contextual Embeddings, Contextual BM25 and reranking.